**Vocabulary for deciding whether a Claude Enterprise MCP tunnel is compromised**

*Tunnel stack.* The software that an organization runs in its own cluster or host for an MCP tunnel, installed with Helm, Docker Compose, Argo CD or `kubectl apply`.

*Compromise response.* The procedure that shuts a tunnel down and replaces it. It exists because someone who takes the connect token together with a certificate's private key from the stack can operate a proxy that Anthropic trusts, and can read the organization's requests through it.

*Leaked-token response.* A separate procedure, reserved for incidents that match none of the compromise cases. A leak moves out of this category in two ways: a connect token and a setup token could both have been exposed, or two attempts to revoke the leaked token have failed.

*Private key exposure.* Any chance that the private key of the certificate authority (CA) or of the server certificate got out. The `mcp-tunnel` Secret and the `data/` directory can each hold such a key, so possible exposure of either one is handled as a compromise too.

*Unaccounted credential.* A CA or token on the tunnel that nobody can explain once the CA fingerprint of every install has been checked. Finding one calls for the compromise response.

*Suspected intruder.* Suspicion is sufficient, whether it concerns a cluster or host that runs the stack or an Owner's account or session. For a cluster or host, the scope is every tunnel with an install there, so a cluster carrying installs of three tunnels produces three responses.